# Four wrong assumptions about Claude Tag API responses

Developers who bring habits from other REST services to the Claude Tag API tend to misread `404` and `409`.

**"A `404` everywhere means I have the wrong URL."** The API is a beta, open to Claude Enterprise organizations only. All of its endpoints return `404` when a request lacks `anthropic-beta: experimental-claude-tag-2026-10-21`, and they do the same when the API isn't enabled for the organization.

**"A `404` on a saved channel means the channel is gone for good."** Removal is one possibility, but a channel or workspace can also be given another ID. Search your list of workspaces for a workspace's current ID, or locate a channel through Slack's own IDs. If you can't list workspaces either, the evidence says nothing about the saved ID. It might still be valid, so hold on to it and repair the listing error first.

**"A credential keeps its ID until someone deletes it."** Credentials live in a Claude Tag Bundle alongside repositories, plugins and domain entries. Whenever a person replaces a credential's secret in claude.ai, the credential gets a new ID and the old one returns `404`. To find it again, list the Bundle's credentials and match on name and hosts.

**"A `409` will warn me if my read has gone stale."** Suppose your code reads a channel, a colleague's change to it finishes, and your code then writes. That sequence produces no `409`. A `409` without an error code arises when something else changes or removes the resource while your request is running. Read the resource again at that point, and resend the change only if you still need it. When the `409` does carry a code in `error.details.error_code`, look that code up instead.